**Q: My understanding is that Salesforce's describe call lumps together picklist values from every record type. Is that true, and if so how do I get the values for just one?**

That is true. `GET /sobjects/{type}/describe` gives the unscoped union of picklist values, without limiting them to any record type. For values scoped to a single record type, the salesforce-api skill in Anthropic's claude-tag-plugins repository points to a different endpoint of the Salesforce REST API:

```
GET /ui-api/object-info/{type}/picklist-values/{recordTypeId}
```

Here `{type}` is the object, such as `Opportunity`, and `{recordTypeId}` is the ID of the record type. The master record type has the ID `012000000000000AAA`, so its values for Opportunity come from:

```
GET /ui-api/object-info/Opportunity/picklist-values/012000000000000AAA
```